**Per-session or per-server-URL: the cache key question**

Choosing a key for cached list results was unresolved for Model Context Protocol (MCP) implementers in early 2026. In February, the Python SDK's design issue on client-side list caching had not settled between keying by session and keying by server URL. An April issue in the agentgateway project documented gateway implementers shipping per-session caching, since the spec gave no guarantee of cross-session validity. Both examples serve as evidence in SEP-2567, the sessionless MCP proposal created 2026-03-11.